**Q: Command-line flags always beat settings files, right? So `--dangerously-skip-permissions` should still work in Claude Code even if bypass mode is disabled in settings?**

Not in this case. While `permissions.disableBypassPermissionsMode` is set to `"disable"`, Claude Code ignores `--dangerously-skip-permissions`. The session still opens, but in a different permission mode, such as the one named in `permissions.defaultMode`.

```json
{
  "permissions": {
    "disableBypassPermissionsMode": "disable",
    "defaultMode": "acceptEdits"
  }
}
```

The flag normally selects `bypassPermissions` mode, where Claude Code runs everything without asking, and takes precedence over `defaultMode` for one session. With settings like these, passing it does not get you into that mode. If the flag seems to do nothing on a work machine, check whether the key is set, since organizations typically deploy it in managed settings.